An elevator servicing firm schedules its mechanics with a Java application built by Maven. A new feature will have Claude condense fault logs, with the calls going through the firm's AWS account, and the developer has `pom.xml` open with no idea which coordinates to enter.

Claude in Amazon Bedrock, the Messages API on the `bedrock-mantle` endpoint, takes two Maven dependencies in Java. Both have the `groupId` `com.anthropic`, and both are at version 3.27.0:

```xml
<dependency>
    <groupId>com.anthropic</groupId>
    <artifactId>anthropic-java</artifactId>
    <version>3.27.0</version>
</dependency>
<dependency>
    <groupId>com.anthropic</groupId>
    <artifactId>anthropic-java-bedrock</artifactId>
    <version>3.27.0</version>
</dependency>
```

Only the `artifactId` differs between the blocks: `anthropic-java` in the first and `anthropic-java-bedrock` in the second. The second entry is the Bedrock-specific one, and it is declared beside the first, not in place of it.